# Four things decided when a Claude Managed Agents session starts

In Claude Managed Agents (beta), an *agent* is a persisted, versioned configuration created once with `POST /v1/agents`, and a *session* is a single run of it, started with `POST /v1/sessions`. The fields `model`, `system` and `tools` belong to the agent and are not top-level session fields. Several other choices do attach to the individual session.

**Spending.** A session can carry a hard dollar cap, supplied as `budget` when the session is created. The amount is counted in cents, so `"500"` means $5. A session that reaches the cap pauses with `budget_reached`, and it resumes once the budget is changed or removed.

**Slow tools.** Passing `async_tools` at session create lets the agent carry on with its task, and reply to messages, while a slow tool call is still in progress. The client answers each call as the event for that call arrives.

**Memory.** A *memory store* is persistent memory that outlives any one session. It joins a session as a resource of type `memory_store`, and stores support preconditions, versions and redaction. With a self-hosted sandbox, the SDK worker syncs a local copy of the store. Attaching a store is a session call and uses the `managed-agents-2026-04-01` beta header, whereas the memory store endpoints themselves use `agent-memory-2026-07-22`. Sending both headers on a memory store request returns a 400.

**Inference location.** This setting starts on the agent and can be changed for one run. The field `model.inference_geo` pins where model inference runs, which is the data residency control, and a session may override the agent's value. A roster uniformity rule also applies to it, which matters once several agents are coordinated together.